Docfarm, a plugin in the Claude marketplace that hosts, shares and tracks content built with AI, names four products that it presents itself as an alternative to: DocSend, Gamma, Lovable and v0. Its listing calls it "the ultimate DocSend, Gamma, Lovable, and v0 alternative built for modern, remote, and distributed global workflows." The comparison is the listing's own positioning.